Late on the night before a client meeting, a vice president at a bank worries that revenue appears as one figure on slide 4 and another on slide 19, and that a headline claims growth the chart beneath it doesn't show. Several people edited the wording, too.

The `ib-check-deck` component of the Pitch Agent plugin on the Claude marketplace is described in its listing as an investment banking presentation quality checker. It reviews a pitch deck or a client-ready presentation, and the listing numbers its checks. The first is number consistency across slides, which concerns the mismatched revenue figures. The second is data-narrative alignment, meaning whether the story told agrees with the data shown, as with the headline and chart. The third is language polish, which applies to the text that passed through many hands.